JavaScript, Apple platforms and Android each have an SDK (software development kit) for MapsGL, an Xweather product. A developer working with any of those three MapsGL SDKs has a matching plugin in the Claude marketplace. Support for all three is part of the description of the plugin called Xweather API & Maps.